The first non-heading line of `change.md` is what the claude-api skill's eval report uses as a variant's one-line description. `change.md` is the file in a non-baseline variant directory that records what changed in the Claude app's harness and why. A descriptive name such as "Better prompt" belongs on that line. The directory itself has to keep the plain `v<N>` form, for example `v1`, because the report builder silently ignores directory names with extra words attached.